The funding-digest skill in the S&P Global plugin assembles a company universe, the set of companies to query, for each sector in four steps:

1. Seed companies from domain knowledge, using `references/sector-seeds.md`.
2. Pre-validate all seeds with `get_info_from_identifiers`.
3. Expand through competitors with `get_competitors_from_identifiers`.
4. Validate the expanded universe with a second `get_info_from_identifiers` call.

The skill calls this "a validated bootstrapping approach," and it is Step 2 of the workflow.